A site reliability engineer is writing alerts for a nightly plugin test job. His first version pages the plugin's authors on any non-zero result, including nights when the API key was rejected or the runner timed out.

Claude Code's `claude plugin eval` (v2.1.269 or later) separates these outcomes from a failed suite, which exits 1. Exit code 2 marks a partial run: either the `--max-cost-usd` cost ceiling was hit, or the credential was rejected before or at the first run. The JSON result, such as the `results.json` named with `--json`, is still written, carrying `partial: true` and the reason. Exit code 130 means the command was interrupted, and partial results are written. Exit code 143 means it was terminated, for example by a CI timeout. He can route each code to the right owner.